An events coordinator at a trade association runs monthly online seminars on Zoom. She asks a contractor for a recap of each one, showing who attended, how good their connections were and what feedback came in afterward.

The contractor's app needs `dashboard_webinars:read:admin`. This Zoom classic OAuth scope, a named app permission, views all users' webinar information on the Dashboard. The partner-built Zoom plugin for Claude (anthropics/knowledge-work-plugins) lists its eight APIs in `classic-scopes.md`:

- List webinars
- Get webinar details
- Get webinar participants
- Get webinar participant QoS
- List webinar participant QoS
- List webinar participants QoS Summary
- Get webinar sharing/recording details
- Get post webinar feedback

Attendance comes from Get webinar participants, connection data from the three QoS (quality of service) calls, and the after-event responses from Get post webinar feedback.